A missing expand button, the icon that Claude shows above an inline MCP App view, can mean that an organization lacks access to one of Claude's display areas. The test is meaningful when the view (one rendered instance of the app's UI) supports `fullscreen`, Claude on the web or the main Claude Desktop window has been reloaded, and the conversation has the unified Claude experience that combines chat and Cowork. The feature being tested is the side panel next to the conversation, and an MCP App should continue to function where it is absent.